**The default redirect URI for managed MCP server sign-in**

```text
http://127.0.0.1:53280/callback
```

This is the address on which Claude Desktop, by default, receives the OAuth sign-in for every managed MCP server (a server that an administrator configures for the organization). An administrator who owns the OAuth client registers the URI on that client. Where clients register themselves, the administrator allows it on the authorization server instead. An identity provider that accepts any loopback port also matches the shorter `http://127.0.0.1/callback`. Gateway single sign-on and bootstrap sign-in are separate cases, because each registers a loopback redirect URI of its own.